`drun_` IDs identify `deployment_run` records in Claude Managed Agents (beta). One such record is written for every trigger attempt of a scheduled deployment, whether the cron schedule fired it or someone ran it manually. The record holds one of two outcomes: the `session_id` of the session that was created, or an `error.type` value naming the failure.